How do you get one trace that runs from your PHP code down to the Claude API? Place the Anthropic PHP SDK call inside an OpenTelemetry span that your application owns, for instance a span named `summarize_issues` around a summarization step. Read from the innermost level outward, the result is an API span inside an SDK span inside your span. Calling the SDK from within your own span is the technique that links API spans to your traces.